Owners can judge for themselves what is easy, so a growth report should rank its recommendations by how big their impact is. Exactly three are given, not five, and each needs a step that can begin today, a justifying number from the report, and a rough size for the opportunity or risk. Weeks that need no change should be reported that way, since invented weekly actions teach owners to tune them out. These rules govern Claude's closing actions in growth-pulse, part of Anthropic's Small Business plugin.